**Q: I keep a long prompt in a file but want to add a line or two inline. Can I set both `prompt` and `prompt_file` on the Claude Code Base Action?**

No. The Claude Code Base Action (`anthropics/claude-code-base-action@beta`), which runs Claude Code inside a GitHub Actions workflow, accepts its prompt through one of two inputs. `prompt` holds the prompt text itself, and `prompt_file` holds a path to a file containing the prompt. One of them must be provided, but not both. Neither input is required individually, and each defaults to an empty string. For your case, put the extra lines into the file and point `prompt_file` at it:

```yaml
- name: Run Claude Code with prompt file
  uses: anthropics/claude-code-base-action@beta
  with:
    prompt_file: "/path/to/prompt.txt"
    anthropic_api_key: ${{ secrets.ANTHROPIC_API_KEY }}
```